**Our scanner is slow. Can the admin bump the Inference hooks timeout to 30 seconds?**

No, the ceiling is 10,000ms. Inference hooks, available to Claude Enterprise organizations, give the administrator two settings for how long Anthropic waits on your AI security server's allow or deny verdict, and each accepts 1 to 10,000ms:

- The verdict timeout defaults to 5,000ms and also governs tool call frames.
- **File verdict timeout (ms)** is separate, governs file frames, and defaults to 10,000ms.

You have room to double the first from its default, while the file timeout already starts at the maximum. Anything slower times out, which is a webhook failure handled by your organization's failure handling setting.